**`FORCE_HYPERLINK=1` in Claude Code**

`FORCE_HYPERLINK`, set to `1`, makes Claude Code output clickable OSC 8 terminal hyperlinks in a terminal that supports them but that Claude Code doesn't auto-detect. Without the variable, Claude Code turns on most hyperlinks only after detecting terminal support. Two kinds of link don't depend on that detection: the PR or merge request badge in the footer and long sign-in URLs are links whether the variable is `1` or unset.

```bash
export FORCE_HYPERLINK=1
claude
```